Marek, a data engineer, already has `claude` installed on his laptop and uses it from the terminal. In VS Code, though, the Claude Code extension says that the Claude Code program for this computer could not be found. He has a pipeline fix to ship and would rather reuse his working installation than hunt for another extension package.

The extension has a setting for this: `claudeCode.claudeProcessWrapper`. The error means that the extension looked for the copy of Claude Code bundled inside it and found none built for his computer. Marek sets `claudeCode.claudeProcessWrapper` to his separately installed `claude` binary.

This route is open in both forms of the error. It can replace installing the package for the correct platform, the fix when the message says which build the extension holds, and it can replace reinstalling from the Extensions view, the fix when the message doesn't say.